When a validation error turns up while restricting web search or fetch in Claude Managed Agents, the rules to check are those for `allowed_domains` and `blocked_domains`. Those two are not the whole picture for a session, however. A developer working out what an agent can reach on the web should also account for the organization's Console web settings and for `allowed_hosts`.